**`workspace_id` query parameter (List API Keys, Claude API)**

`workspace_id` is an optional string query parameter of the Claude API's List API Keys endpoint, `GET /v1/organizations/api_keys`. It filters the organization's API keys by Workspace ID. The value is a single string, such as `wrkspc_01AbCdEfGhJkLmNpQrStUvWx`, added to the query string of the request as shown here:

```bash
curl "https://api.anthropic.com/v1/organizations/api_keys?workspace_id=wrkspc_01AbCdEfGhJkLmNpQrStUvWx" \
    -H 'anthropic-version: 2026-10-21' \
    -H "Authorization: Bearer $ANTHROPIC_API_KEY"
```